**Q: Our company has a parent organization with several linked Claude Enterprise orgs. Can one key see who requested a connector in a child org?**

Yes, with the right key. On List Connector Request Requesters (beta Connectors API), a `read:compliance_org_data` or `read:org_audit` key that was created for all of the parent's linked organizations can pass the `organization_id` query parameter. The call then reads that child organization in place of the one where the key was created. Supply either the child's UUID or its ID prefixed `org_`.

The errors tell you what went wrong. A value in neither format returns 400. An organization that isn't a child of the key's parent returns 404, as does one where the Connectors API isn't available. The `read:compliance_org_data` scope is accepted only while the Compliance API is enabled.